**Deciding whether to background a busy Claude Code session**

Moving a Claude Code session to the background with `←` can stop or interrupt background work that is still in flight, so Claude Code asks first in that case. The options are to confirm and background anyway, or to pick `Stay` so that the work can finish. The `/tasks` command helps with the choice by showing everything that is running. This confirmation, part of the research-preview agent view feature, is the `Background this session?` dialog.